Label accuracy in Anthropic's long triage-agent test on Claude Sonnet 5 was scored out of 20. The three arms run on August 24, 2026, all averaged 14.2: no changes, an effort switch and added tool mid-session, and the same two changes on the first request after compaction (the summarizing of earlier context). A fourth arm of six sessions, run August 25, 2026, put both changes on the request that triggered compaction and averaged 14.7. All arms used the 5-minute prompt cache.